Within Anthropic's Small Business plugin, the ap-processor skill gives vendor statements a narrow role. A vendor statement is a list of open invoices, and the skill classes it as a reconciliation tool rather than a bill. Claude is told to use a statement to find invoices that are missing and never to create entries from it.